**Wall-clock time of an eval pass**

Wall-clock time is the elapsed time for one pass of an eval over a Claude-powered app, from start to finish. When preparing the estimate for an eval hill-climb, the loop that reruns a fixed eval after each change, obtain this figure by measurement: time a real run end-to-end, then scale the result. It should not be estimated.